Changing the number of seats, updating a payment method, correcting a billing address, or setting spend limits and extra usage doesn't require being an Owner in a Claude Enterprise organization. A member set to "Custom" can do these tasks through a custom role. Someone who only needs to check invoices, plan details, seat counts, billing addresses, and usage spend can be given read-only access instead. Both come from the Billing admin permission: "Can manage" for the changes, "Can view" for looking.